# Questions and answers: who is working on what in the MCP Security Interest Group

**What is this group, and when was it chartered?**
The Security Interest Group (Security IG) vets Model Context Protocol (MCP) security threats, proposals and disclosure questions and routes validated work to its owner. Its initial charter carried the date 2026-06-13.

**Which discussion topic is marked as under way?**
SDK vulnerability disclosure is listed as "In progress". Its champions are the facilitators, the role held by Den Delimarsky and Paul Carleton of Anthropic for the initial term. The SDK maintainers are a related group, connected through coordinated handling of SDK security advisories and cross-SDK security defaults.

**Has the group settled how tools are identified across different servers?**
It has not. Tool identity across servers stands on the agenda with the status "Open", and no champion is named for it.

**Are capability declarations hints, or are they contracts?**
That question remains undecided. It is an open topic without a champion, and the Security IG does not take it on alone: the discussion is joint with the Tool Annotations Interest Group.

**How do those two groups divide annotation work in general?**
Designing the annotation model is the job of the Tool Annotations IG and is out of scope for the Security IG, which supplies security requirements as input. Trust and sensitivity annotations, covered by SEP-1913, span both groups.

**Where can a newcomer discuss these topics?**
The `#security-ig` channel on the MCP Contributors Discord is open to anyone, and conversation continues there asynchronously between calls.